One terminal command is enough to add Claude API support to a new Go service. Go's `go get` tool fetches Anthropic's SDK when it is given the SDK's full path, including the trailing `/v2`. That same string later appears in the program's import block, where it supplies the `anthropic` package. The installation step is:

```bash
go get github.com/anthropics/anthropic-sdk-go/v2
```